Brand.ai designed its brand management platform around Claude's context window, the amount of text the model can take in at one time. Anthropic's case study on brand.ai, which does not name a Claude version, says this window allows Claude to process entire brand guidelines at once. Around the model, brand.ai implemented two complementary retrieval systems. One surfaces relevant brand insights, and the other maintains context in conversations.